**Quarterly investor letters: what does Claude draft from, and does anything check the draft?**

Anthropic's guide "The AI investment firm" names four inputs for investor letters and quarterly commentary: performance, attribution, portfolio-company updates, and portfolio managers' notes. Claude takes these from the firm's reporting pack and drafts the letter from them. There is also a checking step. After drafting, Claude follows a Marketing Rule skill to review the draft. The guide calls this a "first-pass check," so the order is to draft from the reporting pack first and then run the Marketing Rule skill over the result.